**Q: Anthropic just approved our Enterprise Frontier Safeguards application. So it's active now, right?**

Not yet. Approval for Enterprise Frontier Safeguards (EFS), which is in beta, makes your company eligible and nothing more. Two steps remain before EFS is actually on: your company has to accept the EFS terms, and it has to set up a workspace.

On Claude Platform, you continue in the Verification Portal, Anthropic's site for applying to programs, using the setup button that it shows. Claude Platform on AWS and Claude Models on Google Cloud (Anthropic managed) each have their own EFS setup guide to follow. Until the terms are accepted and a workspace is set up, treat EFS as off, whatever the application status says.